**Q: For Claude's label blocking, I assume I type in the label's name, and picking the parent covers everything under it?**

Neither assumption holds. The local Microsoft 365 connector in Claude Desktop identifies each Microsoft Purview sensitivity label by its GUID, not its name. To find the GUIDs, connect to Security & Compliance PowerShell and run:

```powershell
Get-Label | Format-Table DisplayName, Name, Guid
```

Copy the value in the `Guid` column for each label you want blocked. Listing a parent label doesn't block its sublabels, so give every sublabel you want blocked its own place in the list.